A growth marketer named Tomás wants an assistant to read his company's Mixpanel reports, but the engineering team has no time to issue credentials or build a connector. He assumes the idea is blocked until someone writes code.

No such setup is needed with Claude in Chrome, Anthropic's browser extension for paid plan users. It relies on browser use, meaning that Claude operates websites through the browser sessions that are already open. If Tomás is logged into Amplitude and Mixpanel, Claude can access the same dashboards and reports that he sees. There are no API keys to create and no integrations to configure.

His steps are to install the extension, sign into the analytics tools in Chrome, and describe the metrics he wants. Claude then navigates to the reports using his sessions.